# The opening months of an MCP release

Eight months ahead of a Model Context Protocol (MCP) specification release, maintainers and working groups are asked for feedback on a roadmap that the Core Maintainers have proposed. That step marks the start of planning. Two months later, with 6 months remaining, the priorities become public and SEPs (proposals to change the specification) start going through scheduled reviews. The MCP release cycle names this second milestone "Core Maintainer review opens."